**Huge git repo, and Bash commands in Claude Code lag waiting on the edit diff. Was that addressed?**

It was, in Claude Code 2.1.333. That release improved how long Bash commands wait for the Bash edit diff, the diff of edits tied to a Bash command, in very large git repositories. It also added a point at which Claude Code gives up: after 8 failed tries with no quick success, it stops trying in that repository for the session. Both parts of the condition count, the 8 failures and the absence of a quick success. The stop is scoped to that repository and to that session.